Two failures in a Claude Managed Agents sandbox look unrelated but share a cause. In one, a command-line tool looks for an `sk-` prefix on its key and may quit at startup, ahead of any network call. In the other, an AWS SigV4 client sends signed requests that the service turns down. Each client worked locally on an opaque placeholder, the first inspecting it and the second signing with it. The real secret is swapped in only at egress, outside the sandbox, which is how a vault's `environment_variable` credential works.